All pinned to `"us"`, all pinned to `"global"`, or all unpinned: those are the valid arrangements for a group of cooperating agents in the Claude Managed Agents beta. A mix, such as one pinned agent among unpinned ones, is not allowed. The group covers the agent that holds the `multiagent` configuration plus each agent in the `predefined_agents` lists under `subagents` and `workflows`. The value compared across them is `inference_geo` in each agent's `model` object.